**I've been marking sessions as dead when they hit the spend cap and starting over. Is that really necessary?**

It's allowed but not required. In Claude Managed Agents, a `session.status_idle` event with `stop_reason.type` of `budget_reached` means the session reached its spend cap and paused. That state is not terminal, so the session can continue.

Sending events won't wake it: no event resumes a session paused at its budget, and a `user.interrupt` sent then is accepted and ignored. To resume, change the session's `budget` (typically by raising it) or remove it. A budget's amount is in cents, so "500" is $5. If you'd rather not spend more, treat the session as done and break out of your stream loop.